Optilogic's listing in the Claude Marketplace includes an inventory capability concerning safety stock, the buffer inventory held against uncertainty. The listing says Optilogic can place safety stock across a full supply chain network. It also says the platform shows what it costs to hit a given service level.